**Q: I'd rather script the removal of an EFS eligibility mark than click around. Is the Claude Console the only place it can be done?**

You can use either the Claude Console or the API. In the Console, open the customer's user profile and turn off **EFS eligible**. With the API, send the same request that removes the mark for zero data retention (ZDR): the instructions are written for ZDR, but the request for Enterprise Frontier Safeguards (EFS) is identical.

Build two checks into your script. Remove the mark only after the customer's traffic has moved off EFS, and skip any customer you'll serve with ZDR, because that mark covers ZDR as well. Afterward, retrieve the user profile and look at `programs.efs` to check the status.